Code that needs to recognize an Amazon S3 bucket labeled **Deleting** in the Claude Console should look at two Admin API values for customer-owned storage in the Enterprise Frontier Safeguards beta. The lifecycle field `status.type` reads `draining`, for a bucket that workspaces used earlier but use no longer. A further `status` field turns `true` when the delete begins, and that field is `removal_started`.